A nonprofit's part-time counsel can locate only four signed vendor agreements across several Drive folders, and the organization has no contract management system. He doubts that setting up a review tool is worth it. The cold-start-interview skill in Anthropic's commercial-legal plugin, from the claude-for-legal GitHub repository, addresses teams with poor contract visibility, meaning scattered Drive folders and no CLM (contract lifecycle management system). Claude is told to accept whatever they can pull together, since templates plus even 3-5 agreements are better than nothing. There is a condition attached. Every section of the practice profile, the document describing the team's positions that the plugin's skills read, must carry this flag:

```
[LIMITED DATA — N agreements reviewed]
```

For this counsel, N would be 4.